Daniel built one assistant for a property management company. Its single prompt now covers rent calculations, maintenance scheduling and tenant letters, and it grows with every new duty. He wishes the assistant could hand each kind of job to a helper that knows only that job.

The Agent tool in the Claude Agent SDK fits. It lets an agent delegate specialized work to subagents, and each subagent has its own instructions, tools and expertise. Daniel could define one subagent for finances and another for correspondence, each as a markdown file in `.claude/agents/`, and tell the main agent in its system prompt which questions go where.

In Python he allows the tool and loads the project's settings, which include the subagents:

```python
ClaudeAgentOptions(
    model="claude-opus-5-5",
    allowed_tools=["Agent"],
    setting_sources=["project", "local"],
)
```